A runbook is being drafted for whoever deploys a ski-rental shop's sizing assistant, which runs on Claude Managed Agents on Amazon Bedrock. The author asks what to check in the shell before typing any Terraform command.

Two checks belong in the runbook when the beta Anthropic Terraform provider is set to `platform = "bedrock"`. The first concerns the environment: the provider stops if `AWS_BEARER_TOKEN_BEDROCK` is set, so the variable has to be cleared beforehand.

```bash
unset AWS_BEARER_TOKEN_BEDROCK
terraform apply
```

The second concerns the AWS identity. Terraform has to run as an IAM role. An IAM user is the wrong kind of identity for this platform, so a deployer who normally works as an IAM user switches to a role first. Both conditions apply together, and meeting one doesn't remove the other.